A freelance hardware designer, Aiko, gets varied questions from a client about one KiCad project: what a list of rule-check findings means, whether the board is ready to order, and where the drill files are. She wonders which of these her Claude setup is meant to handle. The PCB Checker for KiCad plugin, listed in the Claude marketplace, includes a component named `kicad-checks`, and its description names the occasions for using it. It is for use before checking a KiCad board or schematic and before someone orders a PCB, meaning a printed circuit board. It also applies when someone asks about DRC or ERC findings (design rule check and electrical rule check results), Gerber files, drill files or a parts list from a KiCad design. All three of the client's questions fall within that list.